**After the first session: matching needs to Claude Managed Agents features**

A first session with Claude Managed Agents (beta) is usually simple. The application sends a message, reads the events that come back and stops at `session.status_idle`, the event that an agent emits when it has nothing more to do. Production work raises further needs, and several have a specific feature or sample behind them.

**The same agent will be used many times.** An agent consists of the model, system prompt, tools, MCP servers and skills. Managed Agents lets developers define these as reusable, versioned configurations. In the Python SDK, the object returned by `client.beta.agents.create` on an `Anthropic()` client carries both an `id` and a `version`.

**The agent needs direction partway through a task.** Events are the messages exchanged between the application and the agent. The session event stream is where an application handles them, and it is also the way to steer the agent while it is still running.

**The work should recur on a timetable.** Scheduled deployments run an agent on a recurring cron schedule, which suits a job such as a report that has to be produced on a regular basis.

**Users keep asking about the same documents.** The knowledge wiki quickstart shows a pattern for this. A document corpus is distilled once into a knowledge wiki, and later questions are answered from the wiki for a fraction of the cost. The code is under `managed-agents/knowledge-wiki` in the `anthropics/claude-quickstarts` repository on GitHub.